**When the person who set up an integration leaves a Claude Enterprise organization**

An integration keeps its access after the employee who created its credential is removed, deprovisioned through the identity provider, or moved to a lower role. Removal and deprovisioning cut off the person, while the credential remains active and retains the scopes it started with. Time does not end it either, as one created in claude.ai has no expiry. The reason is ownership: Claude Enterprise Admin API keys are the property of the organization and are not tied to any single user.